Reusing a Messages API streaming accumulator against a Claude Managed Agents session stream will not work without changes. Such code looks for `content_block_delta`, while Managed Agents live previews (incremental assistant text sent during generation) have their own wire format. The type to match on in a preview's `delta` object is `content_delta`, as in this fragment:

```json
{"type": "content_delta", "index": 0, "content": {"type": "text", "text": "Here is the summary"}}
```